A developer of a video production pipeline added a short sleep before approving her helper agents' actions, because approving right away sometimes failed. She wants something sturdier than a guessed delay.

Claude Managed Agents (beta, header `managed-agents-2026-04-01`) has a better trigger. On the primary stream, meaning the session-level stream at `/v1/sessions/{session_id}/events/stream`, a subagent's `session.thread_status_idle` event can show up ahead of the tool call events listed in its `stop_reason.event_ids`. Confirming a call whose event hasn't arrived can return a 400 error.

Instead of working from the idle event's ID list, she should react to each call's own event. When it arrives on the primary stream, check its `evaluated_permission` value; if it is `ask`, send the `user.tool_confirmation` with `tool_use_id` then. The field is `evaluatedPermission` in Java and PHP, and `EvaluatedPermission` in C# and Go.